A startup founder reviewing the year's credit top-ups wants to know which ones were ready-made packages, and she would like a reference for each payment.

The `platform_prepaid_credits_purchased` activity in the Claude API's compliance activity feed (`GET /v1/compliance/activities`) records prepaid credits purchased for the organization, and two optional fields answer her questions. `bundle_id` names the predefined credit bundle that was bought, when the purchase was of a bundle rather than a custom amount. `purchase_id` identifies the purchase that was paid, with a value such as "cpur_01HX...".

Both fields are optional and may be null, so any script or spreadsheet formula she builds should cope with records where either one is missing.